**First plugin for Claude Code here. I made a `.claude-plugin` folder and put my skills and commands inside it next to plugin.json, to keep things tidy. Is that right?**

Not quite, so move them up one level. The manifest belongs at `.claude-plugin/plugin.json` under the plugin root, and that's the only plugin file that goes in that folder. Everything else, `skills/`, `commands/` and `hooks/` included, sits at the plugin root itself:

```text
my-plugin/
├── .claude-plugin/
│   └── plugin.json
├── skills/
├── commands/
└── hooks/
```

The plugin root here is `my-plugin/`, and the component directories are siblings of `.claude-plugin/`, not children of it.